**Our issue tracker's CLI prints ticket IDs all through my Claude Code sessions, and I keep copying them into a browser. Can they become clickable?**

The `footerLinksRegexes` setting is built for this. You give Claude Code a regex and a URL template, and when the regex matches turn output, a clickable badge shows up in the footer below the input box. Turn output covers tool results, including file contents and fetched pages, as well as Claude's own responses.

The intended use is converting IDs printed by project CLIs, such as issue trackers and review tools, into session links. Configure it in user or managed settings; by default it's unset and no badges render. At most 5 badges appear, and a slow regex blocks the UI, so keep patterns linear.